**Code review: a Claude Platform OAuth approval flow**

The Python below, from a billing integration on Claude Platform OAuth (beta), makes a pushed authorization request (PAR) with the `requests` library and validates the callback.

```python
state = "billing-flow"
params["state"] = state
params["code_challenge"] = code_verifier

resp = requests.post(
    "https://auth.claude.com/v1/oauth/par",
    auth=(client_id, client_secret),
    data=params,
)

def check_callback(query):
    return query.get("iss") in (None, "https://auth.claude.com")
```

**Comment 1: remove `auth=`.** It produces an HTTP Basic `Authorization` header. `auth.claude.com` never takes credentials from that header, and the PAR endpoint can refuse the call for having it. The query string is no alternative, since credentials there are rejected. Move them into the body; form encoding and JSON both work with the matching `Content-Type`.

**Comment 2: `state` is a constant.** Generate a random value for each request, use it once, and keep it within 2,048 characters.

**Comment 3: the challenge is the raw verifier.** `code_challenge` must be `BASE64URL(SHA256(code_verifier))` with no padding, sent with `code_challenge_method` set to `S256`. The verifier needs 43 to 128 characters. Also confirm that the `redirect_uri` in `params` matches a registered URI exactly; it has the same 2,048-character cap.

**Comment 4: the callback check is wrong in three ways.** After approval the browser arrives with `code`, `state` and `iss`. This function never compares `state`, tolerates a missing `iss`, and expects the endpoints' host. The correct issuer is `https://identity.anthropic.com/users`:

```python
def check_callback(query, sent_state):
    return (
        query.get("state") == sent_state
        and query.get("iss") == "https://identity.anthropic.com/users"
    )
```

Exchange `code` at the token endpoint once both conditions pass.